`ANTHROPIC_BASE_URL=http://127.0.0.1:8400` is the quickstart stack's setting for clients and workers on the machine that runs the self-hosted Claude Managed Agents server. It's the wrong value for a session's worker container, because the container can't reach the server at that address. When you start one container per session with `ant beta:worker run`, don't carry this line over:

```bash
export ANTHROPIC_BASE_URL=http://127.0.0.1:8400
```

Give the variable an address that the container itself can reach.